The CA limit on an MCP tunnel in Claude Enterprise is two: a single tunnel never holds more than two certificate authorities (CAs). Freeing a slot means revoking one of them, and revocation has an immediate cost. Every install of the tunnel stack that still uses the revoked CA starts failing requests right away. Those failures continue until an Owner (Owner or Primary Owner) adds that CA to the tunnel again or you replace it.